A sidebar widget on a sports league's intranet should show the five newest company add-ons, but it prints all of them even though the developer passed `limit=5`. The widget calls the Plugins API of a Claude Enterprise organization through the Python SDK, whose loop fetches more pages as needed. Wherever the SDK or the `ant` CLI pages automatically, `limit` is the page size and not a cap on the total. The same holds for `Limit` in C# and Go and `.limit()` in Java and Rust.

The cap belongs in the developer's own loop:

```python
client = anthropic.Anthropic()

plugins = client.organization.plugins.list(owner_type="organization", limit=5)

for count, plugin in enumerate(plugins, start=1):
    print(f"{plugin.id}: {plugin.name}")
    if count == 5:
        break
```

This call lists plugins in the organization's own marketplaces, newest first, using an Enterprise Admin API key.